# Code review: a resume loop in the Python SDK

This Python loop uses Resumable Messages, the Claude API beta that continues a paused turn with a resumption token, on Claude Opus 5.6.

```python
import anthropic

client = anthropic.Anthropic()
user = {"role": "user", "content": "Write a 20,000-word guide to SQL indexes."}
blocks = []
resumption = {"type": "enabled"}

while True:
    messages = [user]
    if blocks:
        messages.append({"role": "assistant", "content": blocks})
    with client.beta.messages.stream(
        model="claude-opus-5-6",
        max_tokens=32768,
        messages=messages,
        resumption=resumption,
        betas=["resumption-2026-10-08"],
    ) as stream:
        response = stream.get_final_message()
    blocks.extend(response.content)
    resumption = {"type": "enabled", "token": response.stop_details.resumption.token}
```

**No exit condition.** The last line assumes that a token is always present. At `end_turn` or `tool_use`, `stop_details` carries no `resumption` field. Break out as soon as no token of type `available` comes back.

**No ceiling.** One turn may pause many times, so `while True` needs a limit that you choose. Cost is a reason to add it: each resuming request treats the turn's earlier output as input.

**Blocks are appended too early.** The loop extends `blocks` before inspecting the response. In the rare `schema_enforcement_failed` case, the response has to be discarded, and its tool calls left unexecuted.

**The ending is missing.** Collecting everything in one `assistant` message is correct. At a stop such as `end_turn`, the final `content` joins that same message. The following `user` message must be sent with no token, so the stale token in `resumption` has to be cleared.